**Q: If I run `/matter-update` from the litigation-legal plugin and can't remember the matter's slug, I assume it helps me pick one instead of just stopping. Is that so?**

That's correct. The slug, which identifies the matter, is a required input of the `matter-update` skill in the litigation-legal plugin of anthropics/claude-for-legal, so an update can't be logged without one. When a user leaves it out, the skill directs Claude to ask for it and to present a short list of recently updated matters to choose from. The slug still has to belong to a matter that appears in `_log.yaml`, the matter log, before the update is recorded.